# Questions about getting started with interactive connectors in Claude

An interactive connector displays an app from a connected service, such as an analytics tool or a task tracker, in a Claude conversation.

**How do I see only the interactive ones on my computer?**
In claude.ai or the Claude desktop app, go to https://claude.ai/directory/in-chat-ui. That address opens the **In-chat UI** list of the Connectors directory.

**Where is that filter on a phone?**
In Claude for iOS and Android, start from **+** in the message box and select **Connectors**. The **+** at the top of that page opens the directory, and if a menu opens, select **Browse connectors**. **In-chat UI** is an option in the directory's sort and filter menu. You may also notice an **Interactive** label on a connector's row.

**Is there a separate switch for the app?**
No. When you add the connector from the directory in claude.ai or the desktop app, its app comes with it, and there is nothing else to turn on.

**I have two similar connectors. How do I get the right one?**
Put the name of the service in your message, or use the **+** menu to turn off the connectors you don't want.

**What if I ask and no app shows up?**
Verify in the **+** menu that the connector is on, then ask once more and name the service.

**Can I make a cramped dashboard larger?**
If the app has a full-screen button, use it to give a dashboard or document more space. You can keep asking Claude as you work, because the message box stays on screen.